**Q: One of our settings in Claude for Government has a value I don't remember choosing, and I'd love to know who set it. Also, I was hoping to read back the telemetry headers a colleague entered. Can I do either?**

You can trace where the value came from, but you can't read the headers. On the Config page (**Settings > Config** in the admin portal), expand the setting to open its chain view. The chain view shows the value in effect and where it came from among the levels that Config resolves through, such as the Anthropic default, the tenant or the organization.

Telemetry headers are among the settings that may contain secrets, and Claude for Government never echoes those back in the chain view. You will see that a value is set, but not what it is.